**Five platforms for one model**

Developers working on Google Cloud, Microsoft Foundry, Amazon Bedrock, Claude Platform on AWS or the Claude API can all reach the model that Anthropic positions for the hardest, longest-running technical work. That model is Claude Fable 5.2. Claude Platform on AWS and Amazon Bedrock appear as separate entries in Anthropic's availability list, which has five platforms in total.